The launch post for a knitting-pattern generator is drafted, and it announces that anyone with Claude can get in using that account. The developer has finished setup and considers the work done.

The post should wait. For Signing in with Claude, a Claude Platform OAuth feature that lets people sign up and log in with their Claude account, setting up the OAuth app for sign-in is only the first stage. The developer then offers a way in: people can sign up from the product's connector or sign in from the product itself. Opening the app to any Claude user takes one more action, publishing it for review, and the announcement's promise depends on that step. Claude Platform OAuth is a beta service whose endpoints, parameters, and behavior can change, and it might not be suitable for production use.